`./scripts/build` produces a standalone binary of the Claude Platform CLI in the anthropics/anthropic-cli repository. The output file is named `ant`, and the script places it in the repository root.

```sh
$ ./scripts/build
```

The repository's `CONTRIBUTING.md` offers it as the alternative to `scripts/run`, the script that builds and runs the CLI from source.